**New here. How do I get started with Enterprise Frontier Safeguards on Google Cloud's Agent Platform? Who do I talk to?**

Start with your Anthropic account team. They are the contact for access to Enterprise Frontier Safeguards (EFS), which is in beta, and they supply the setup guide with the full steps. Companies without an account team reach out to the Anthropic sales team at https://claude.com/contact-sales.

Do one check before that conversation: find out whether data retention or data sharing is turned on for any Claude model in your Google Cloud projects. If either is on, tell Anthropic about it first.